Every morning at five, an agent rebuilds the class timetable for a chain of dance studios. Today's run is double-booking rooms, and tomorrow's will do the same until the bug is fixed. The developer wants both runs dealt with.

That takes two actions in Claude Managed Agents (beta) on Claude Models on Google Cloud (Anthropic managed). Revoking Google Cloud access accomplishes neither one.

1. Send `user.interrupt` by itself to the session that is running now. This stops the model response immediately, although a running tool call can complete first.
2. Pause the scheduled deployment so that no new scheduled run starts.

Pausing suits a temporary bug, since manual runs stay allowed. Archiving the deployment instead ends the schedule permanently. Doing only the second step is not enough, because sessions already running keep running after a deployment is paused or archived.